# How to Prepare the Runtime for a Zoom Video SDK for Linux App

These steps follow the Video SDK Linux guide in the partner-built Zoom plugin from anthropics/knowledge-work-plugins. They cover the library symlinks and folders that a C++ app on the Zoom Video SDK for Linux needs, and end with a playback check of captured audio.

**Step 1: Link the SDK library.** The main library is `libvideosdk.so`, and it requires a versioned symlink in the same folder.

```bash
cd lib/zoom_video_sdk
ln -sf libvideosdk.so libvideosdk.so.1
```

**Step 2: Link the Qt5 libraries if the app uses the bundled Qt.** The direction is the reverse of step 1: here the existing file carries the version number and the new link drops it. Five libraries need this treatment in `lib/zoom_video_sdk`: libQt5Core, libQt5Gui, libQt5Network, libQt5Qml and libQt5Quick. All five follow one pattern:

```bash
ln -sf libQt5Core.so.5 libQt5Core.so
```

**Step 3: Create folders for raw data capture.** Raw capture writes audio and video data to output directories, which are placed relative to the location of the binary.

```bash
mkdir -p bin/output/audio bin/output/video
```

**Step 4: Listen to the captured audio.** The guide gives the raw audio format as 16-bit PCM, sampled at 32 kHz, in mono. The `ffplay` command spells that format out:

```bash
ffplay -f s16le -ar 32000 -ac 1 output/audio/mixed_audio.pcm
```

The same three format options turn a PCM file into an MP3:

```bash
ffmpeg -f s16le -ar 32000 -ac 1 -i audio.pcm output.mp3
```